The unified HIPAA configuration is an organization setting available on Claude Enterprise plans. Anthropic provides it for organizations that meet two conditions: they handle protected health information (PHI), and they have a Business Associate Agreement (BAA) with Anthropic. The organization's Primary Owner applies it. It includes products such as chat, Claude Code (local mode), and Cowork (local mode), and it restricts features in the products it includes.